**Launch, create a volume, deploy: the Claude Cookbook agent with the `fly` command**

To put the Claude Cookbook's Python research agent, built on the Claude Agent SDK, behind a URL on port 8000, one route takes three steps in order. From `claude_agent_sdk/`, launch without deploying yet: `fly launch --dockerfile hosting/Dockerfile --no-deploy`. Next, create a volume named `data` with `fly volumes create data --size 1`. Finish with `fly deploy`. Saved conversations persist only if something is mounted at `/data`. The provider that these commands target is Fly Machines.